Parsing KYC documents and evaluating them against a rules grid is the job of the operations plugin in Anthropic's anthropics/financial-services repository. General-ledger recon, break tracing, accruals, roll-forwards, variance commentary and NAV tie-out belong to fund-admin. For deal sourcing, screening, diligence checklists, IC memos and portfolio monitoring, Claude for Financial Services provides a third vertical plugin, which is called private-equity.